A QA engineer has a custom agent that he prefers for test work, and he has named it in his Claude Code settings. He sends off sessions from the agents view all day and wants them to use that choice, with a way to pick a different agent now and then.

Claude Code 2.1.157 made `claude agents` honor the `agent` field in `settings.json` for dispatched sessions. From that version, the agent he set in the field applies to the sessions he dispatches there.

For the exceptions, the release provided a flag that overrides the field:

```
--agent <name>
```

He puts the other agent's name in place of `<name>`, and that choice takes precedence over the `agent` value in `settings.json`.